**Is the work done inside a dynamic workflow tracked separately from my session's budget? I'd like per-thread numbers too.**

It isn't separate. In Claude Managed Agents (beta), the model requests made by a workflow run, a multi-thread job your agent starts, count toward the session's usage and toward its budget.

The run's own events won't give you numbers, because they carry no usage figures. Look at the threads instead: each of the run's threads reports its own `usage`. The thread endpoints are:

```
GET /v1/sessions/{sid}/threads
GET /v1/sessions/{sid}/threads/{tid}
```

In the SDK these correspond to `list` and `retrieve` under `client.beta.sessions.threads`.